# Worked example: one federation profile for the Anthropic SDK, Claude Code and the Claude Agent SDK

A team runs an Anthropic SDK service, Claude Code and a Claude Agent SDK program on one Linux host. It wants all three to authenticate through Workload Identity Federation, which exchanges an identity provider's JWT for a short-lived Anthropic token.

The team writes one profile, a named config file, at `~/.config/anthropic/configs/production.json`:

```json
{
  "version": "1.0",
  "authentication": {
    "type": "oidc_federation",
    "federation_rule_id": "fdrl_...",
    "service_account_id": "svac_...",
    "identity_token": {
      "source": "file",
      "path": "/var/run/secrets/anthropic.com/token"
    }
  },
  "organization_id": "00000000-0000-0000-0000-000000000000",
  "workspace_id": "wrkspc_...",
  "base_url": "https://api.anthropic.com"
}
```

The `oidc_federation` type marks the profile as federated, and `identity_token` points to the JWT file by path. Nothing here is secret, so the file goes into the team's repository.

Its counterpart, `credentials/production.json`, stays out of version control. The SDK writes that secret file with mode `0600`, and it holds `version`, the cached `access_token` and `expires_at`. A `refresh_token` appears there for interactive sign-in.

Next the team selects the profile:

```bash
export ANTHROPIC_PROFILE=production
```

That variable comes first when the active profile name is resolved, ahead of the `active_config` file in the configuration directory and the fallback name `default`. Claude Code and the Claude Agent SDK resolve the active profile in the same order as the Anthropic SDK. The single federation profile therefore authenticates both tools too, and the team configures nothing further for them.